While reviewing a pull request for a real-estate firm's virtual tour app, a team lead sees that a colleague moved the Zoom signing credential into browser code to avoid writing a server step. She needs to decide whether that can be approved. It cannot, according to the UI Toolkit reference in the partner-built Zoom plugin in Anthropic's knowledge-work-plugins repository, which says: "UI Toolkit depends on Video SDK auth; keep `ZOOM_VIDEO_SDK_SECRET` off the client."

The Zoom UI Toolkit relies on Zoom Video SDK authentication, and `ZOOM_VIDEO_SDK_SECRET` is the required `.env` key for generating tokens and signatures on the server. The lead asks for the secret to go back into the server's environment. The server should then generate `VIDEO_SDK_JWT`, a runtime-only value, and return short-lived tokens to the browser, so the browser receives a token and never the secret.